Fifteen minutes is the longest that Claude Desktop on third-party (3P) lets an attempt run when the LLM gateway has returned no response headers. For a streaming response that goes quiet without any keep-alive pings, meaning no SSE `ping` events and no `:` comment lines, each attempt fails roughly a minute after a configured period of silence. That period, in seconds, comes from `inferenceStreamIdleTimeoutSec`, a key for the gateway provider only, available since version 1.44121.1.